**Forced tool calls and warm-up requests do not mix**

A routing service might require a tool call on every Claude Messages API request and also want its tool definitions in the prompt cache before users arrive. Requiring the call in the warm-up request fails with `invalid_request_error`, since a forced tool call is output and a pre-warm request (`max_tokens: 0`) has no tokens to spend on it. The restriction applies whether the request forces one particular tool or any tool. In request terms, those are `tool_choice` set to `{"type": "tool", ...}` and `tool_choice` set to `{"type": "any"}`.